**Claude Tag answers to code behavior questions**

Claude Tag can explain how code in a granted GitHub repository behaves without interrupting the person who wrote it. It clones the repository, reads the code, and posts its answer in the Slack thread.

```text
@Claude in acme/data-pipeline, how does the export retry logic decide when to give up? Name the files involved.
```

The request to name the files attaches proof to the answer, since anyone in the thread can open those files and check.